# Execution Identity, Caller Identity and Agent Reference: A Comparison

Three types in the beta Claude Managed Agents API for Amazon Bedrock identify something in different senses. One names the role that a session runs as, one names whoever made a request, and one names an agent in a multiagent roster.

| Type | What it identifies | Possible forms |
|---|---|---|
| `BetaManagedAgentsBedrockExecutionIdentity` | The role a session runs as | An AWS IAM role |
| `BetaManagedAgentsCallerIdentity` | The caller that made a request | Person, IAM role, IAM user, AWS account's root user |
| `BetaManagedAgentsBedrockMultiagentRosterEntry` | A resolved roster entry | An agent reference with a concrete version |

**Execution identity.** A session on Bedrock runs as an IAM (AWS Identity and Access Management) role. Responses show it as `BetaManagedAgentsAWSRoleExecutionIdentity`, where `role_arn` is a string holding the role's ARN (Amazon Resource Name):

```json
{ "type": "aws_role", "role_arn": "<the IAM role's ARN>" }
```

**Caller identity.** Four kinds of caller exist: `BetaManagedAgentsPersonActor`, `BetaManagedAgentsRoleActor`, `BetaManagedAgentsIAMUserActor` and `BetaManagedAgentsRootUserActor`. Anthropic's API reference advises, "Treat a `type` you don't know as an unknown caller."

**Roster entry.** A request may give an entry as an agent ID string, a versioned agent reference, or `self`. Once resolved, the entry is a `BetaManagedAgentsAgentReference`, with a string `id` and an int32 `version`:

```json
{ "type": "agent", "id": "<agent ID>", "version": 1 }
```

An IAM role therefore appears in two of the three types. It is the only form of execution identity, and it is one of four forms of caller identity.